Before letting her junior analysts lean on an automated review, a finance manager wants to know what it actually covers and in what order.

The validate-data skill in Anthropic's Data Analyst plugin gives Claude an eight-step workflow to follow when someone runs `/validate-data`:

1. Review methodology and assumptions.
2. Run the pre-delivery QA checklist, which covers data quality, calculation, reasonableness and presentation checks.
3. Check for common analytical pitfalls.
4. Verify calculations and aggregations.
5. Assess visualizations, if the analysis includes charts.
6. Evaluate narrative and conclusions.
7. Suggest improvements.
8. Generate a confidence assessment.

The sequence begins with how the question was set up, moves through the numbers and charts, then reaches the written argument. Its last step rates the analysis as ready to share, shareable with noted caveats, or in need of revision.